Download chips and download links are the full `/claude-api hillclimb` eval report's two fallbacks for artifacts it does not show or embed. A download chip stands in for any kind the viewer does not render, namely `file` attachments such as docx or pptx. A download link stands in for a file too large for the roughly 2 MB limit on inlining into `report.html`. That limit keeps the report on the Claude app's eval run from ballooning.